**Post-mortem: why our Claude Mythos 5.1 forecast missed on three lines**

Our verified organization's monthly forecast for Claude Mythos 5.1 was wrong in both directions. All rates below are per million tokens (MTok); the base rates are $10 for input and $50 for output.

**Cache reads, overestimated.** The spreadsheet priced every prompt cache read at 10% of base input, giving $400 for 400M tokens. That percentage varies by model. It is 2.5% on Claude Fable 5.2, Claude Mythos 5.2, Claude Fable 5.1 and Claude Mythos 5.1; 5% on Claude Opus 5.6, Claude Opus 5.5, Claude Sonnet 5.6 and Claude Sonnet 5.5; and 10% on other models. At $0.25 / MTok, our reads cost $100.

**Cache writes, underestimated.** We budgeted 20M tokens at the 5-minute write rate of $12.50, or $250. The service used 1-hour writes, which cost $20 on Claude Mythos 5.1, so the line came to $400.

**Batch jobs, overestimated.** Nightly jobs with 10M input and 2M output tokens were forecast at base rates, $200. Batch API requests are half price on input and on output, so they cost $100.

**Follow-up actions**
1. Store the cache read percentage per model.
2. Give 5-minute and 1-hour writes separate rows.
3. Add a comparison column for Claude Fable 5.2. It costs $8 input and $40 output against our $10 and $50, and it lists the same 1M context, 128K max output, always-on adaptive thinking, `high` default effort and June 2026 knowledge cutoff as Claude Mythos 5.1.